Finished matters in Anthropic's commercial-legal plugin (claude-for-legal repository) stay readable so that they can serve retention and conflicts purposes. Rather than being deleted, a matter's folder is relocated and the date of closing is written to its `history.md` log:

```
matters/<slug>/ → matters/_archived/<slug>/
```

The subcommand that performs this move is `close <slug>`, run as `/commercial-legal:matter-workspace close <slug>`.